Claude for Excel and Claude for PowerPoint share conversation context, and Anthropic illustrates the feature with a financial analyst. The analyst pulls comparable company financials from an open workbook and other data sources, builds a trading comps (comparables) table in Excel, drops the valuation summary into the pitch deck, and drafts the email to the MD (managing director). None of these steps requires switching tabs or re-explaining the dataset. Anthropic calls reducing the back-and-forth across tools "the crux of getting to a finished deliverable faster."